# Pairing Session: Wiring an MCP Server into a Claude Managed Agent

Two developers are looking at this Python SDK call from the Claude Managed Agents beta:

```python
agent = client.beta.agents.create(
    name="MCP Agent",
    model="claude-opus-5-6",
    mcp_servers=[
        {"type": "url", "name": "my-tools", "url": "https://my-mcp-server.example.com/sse"},
    ],
    tools=[
        {
            "type": "agent_toolset_20260401",
            "default_config": {"enabled": True, "permission_policy": {"type": "auto"}},
            "configs": [
                {"name": "web_fetch", "enabled": False},
                {"name": "web_search", "enabled": False},
            ],
        },
        {"type": "mcp_toolset", "mcp_server_name": "my-tools"},
    ],
)
```

**Ines:** Why does `"my-tools"` appear twice?

**Raj:** The first is the server's declaration: type `"url"`, a name and an address. The second is the `mcp_toolset` entry, which points back at that declaration through `mcp_server_name`.

**Ines:** Do we lose the built-in tools by adding MCP?

**Raj:** No. `agent_toolset_20260401` sits in the same `tools` list. It is enabled by default here, and the two `configs` entries turn off `web_fetch` and `web_search`.

**Ines:** I don't see a credential anywhere.

**Raj:** The agent holds none. A vault stores credentials for the server URLs the agent declared, and the session attaches it:

```python
session = client.beta.sessions.create(
    agent=agent.id,
    environment_id=environment.id,
    async_tools={"type": "enabled"},
    vault_ids=[vault.id],
)
```

**Ines:** Square brackets for a single vault?

**Raj:** `vault_ids` takes a list, so one vault or several will do.

**Ines:** And the `auto` policy lets everything run?

**Raj:** A call can still stop and wait for our approval. If no person is watching the run, we reply `deny`. Replying `allow` to every paused call is something we never do.